**Briefing: dropdown guidance in the Zoom plugin for Claude**

**What the plugin is.** The Zoom plugin is kept under `partner-built/zoom-plugin` in the anthropics/knowledge-work-plugins repository on GitHub. According to its README, it helps choose the right Zoom surface, shape implementations, debug failures and route into the right Zoom references, so that a user does not have to read the whole doc tree first. It is installed as a local Claude plugin, with its manifest at `.claude-plugin/plugin.json`.

**Where dropdowns are covered.** The team-chat skill has an example file on the topic, `skills/team-chat/examples/dropdown-selects.md`. It deals with dropdown selects in Zoom's Chatbot API. A dropdown, also called a select, is a menu element that offers a set of options to pick from.

**What a dropdown is for.** The file lists three uses:

| The user needs to indicate | Listed use |
|---|---|
| A channel | "picking a channel" |
| A person | "selecting a user" |
| One of a predetermined set of options | "selecting from a fixed list" |

**How the interaction runs.** The file's pattern has three steps. It opens with sending a card (a structured chat message) that holds a select/dropdown element. Next comes the user's part: they select an option and submit, or trigger an action. In the last step, the selection is handled via webhook, an HTTP callback to the app, and state is updated.

**Related workflows.** The plugin also provides slash workflows, implemented as skills under `skills/`. The `/start` workflow takes a Zoom app idea and routes it to the right product and build path, and `/setup-zoom-oauth` is for choosing a Zoom app's auth model, scopes and redirect flow.